An independent game developer sees a finished-looking copyright complaint on his screen and wonders whether he can paste it into the platform's form tonight. The takedown skill in Anthropic's claude-for-legal ip-legal plugin says no. In send mode (`/ip-legal:takedown --send`), which drafts a DMCA takedown notice, Claude is told to close the in-chat preview with this note: "This is a draft DMCA notice for attorney review, not a notice ready to send. Sending it is a sworn statement with §512(f) exposure. A licensed attorney reviews, edits, and takes professional responsibility before submission. Do not send this unreviewed." Section 512(f) of 17 U.S.C. creates liability for knowing material misrepresentations. The note is addressed to the reviewer and appears in the in-chat preview only, so it is not part of the notice file.